**I expected the first response to contain a fix. I sent "There's a syntax error in my primes.py file. Can you help me fix it?" with the text editor tool. What should come back first?**

Expect a request to look at something. In the text editor tool's standard flow on the Messages API, a supported model such as `claude-opus-5-6` first assesses what it needs to inspect, and the response includes a `tool_use` content block with the `view` command:

```json
{
  "type": "tool_use",
  "id": "toolu_01A09q90qw90lq917835lq9",
  "name": "str_replace_based_edit_tool",
  "input": {"command": "view", "path": "primes.py"}
}
```

The `path` can point to a file or a directory. Edits come afterward, once your code has returned what Claude asked to see.